Players of a board-game companion app ask one rules question after another, and the Python backend sends the whole rulebook PDF again each time.

Claude Platform's Files API removes the repeated upload. Upload the rulebook once, make a separate `client.messages.create(...)` call per question with a text block plus a `document` block that reuses the same `file_id`, and delete the file when finished:

```python
import anthropic

client = anthropic.Anthropic()

uploaded = client.files.upload(
    file=("rulebook.pdf", open("rulebook.pdf", "rb"), "application/pdf"),
)

questions = ["How is the first player chosen?", "When does the game end?"]

for question in questions:
    response = client.messages.create(
        model="claude-opus-5-6",
        max_tokens=16000,
        messages=[{
            "role": "user",
            "content": [
                {"type": "text", "text": question},
                {
                    "type": "document",
                    "source": {"type": "file", "file_id": uploaded.id}
                }
            ]
        }],
    )
    print(next((b.text for b in response.content if b.type == "text"), ""))

client.files.delete(uploaded.id)
```

Uploading and deleting are free, but the document content used in each message is billed as input tokens. This needs SDK 0.124.0 or later, with no beta header, and is not available on Amazon Bedrock or Google Vertex AI.